Tomasz added a block on unsandboxed remote hosts to his company's device management profile, yet nothing changed on any Mac. His organization's Claude Desktop configuration comes from the Enterprise Admin Console.

The key he set, `sshHostSandboxUnavailable`, stops Code sessions over SSH (value `refuse`) on hosts where the policy's sandbox can't start, but where it goes depends on what delivers the configuration. When a bootstrap server or the Enterprise Admin Console delivers it, the key belongs there, and Claude Desktop discards the value from a device management profile. Tomasz moves it to the console.

An organization with neither source puts the key in a profile instead, and that profile must contain the whole configuration, since a profile that sets the key replaces the local configuration. A device's first profile also changes other behaviors.